One search of the company's Confluence wiki gives a sales enablement lead forty pages, and he can't tell which ones matter or whether something is still missing. The discover-brand skill in Tribe AI's Brand Voice plugin for Claude Cowork carries four Confluence tips for this. Confluence spaces often arrange pages in hierarchical trees, so the first tip is to find the brand root page and explore its children. Recently updated pages deserve a check because brand guidelines evolve. A page with many watchers is a sign of important shared content. Finally, attachments should be searched too, since PDF brand guides may have been uploaded to Confluence pages. The tips are recorded in the skill's `search-strategies.md` reference file.